**Common issues listed in the ASM schema overview**

The ASM schema overview is a reference file in the instrument-data-to-allotrope skill of Anthropic's bio-research plugin. Under the heading "Common Issues" it names three problems that arise when converting instrument data to the Allotrope Simple Model (ASM), a JSON-based standard for laboratory data. The first is missing fields, because not all instrument exports contain every ASM field. The second is unit variations, since instruments may use different unit formats. The third is date formats, for which ASM uses ISO 8601.